**Where to learn to use, view and measure Claude's reasoning**

Adding reasoning to a math-practice app on the Claude API raises several questions at once. How is adaptive thinking used? In what way can the app read Claude's reasoning, or stream it? And how many tokens does that reasoning consume? Anthropic's cookbook gathers these subjects around thinking blocks, the blocks that hold the reasoning, in one entry named "Work with thinking blocks."